Cleaning up a large schema loaded from a file takes several steps before it goes to Claude for structured outputs, where the model's reply must conform to that JSON schema. The developer sets `additionalProperties` to `false` on every object, strips unsupported features that would trigger a 400 error, and drops keywords that aren't part of JSON Schema. One more check remains, since the Claude API does not take schemas of unbounded complexity. The bounds involved are called complexity limits, and they form one piece of the structured outputs schema rules for this stable feature on supported Claude models.